Reading two transcripts next to each other is something a user has to request when a custom results page is built for an eval hillclimb on a Claude app. Without that request, the page, which supplements `report.html`, links to transcript files and leaves them out of the body. The feature added on request is the side-by-side transcript view, and it does not lift the ban on embedding transcripts from the test split, the held-out cases.